Sofia and a Claude-based agent share a folder of product manuals. The agent reads a chapter, she fixes a torque value in it a minute later, and she worries that the agent's next change, based on the older copy, will wipe out her correction.

A staleness check guards against this. In an agent harness, the scaffolding of loop, tools and guardrails around a model, write tools such as an edit tool can include a check so that Claude doesn't overwrite a file that has changed since it was last read. Anthropic's April 2, 2026 article on agent harness design gives this as an example of what a dedicated tool allows: the harness gets an action-specific hook it can intercept, whereas a bash tool hands it only a command string. Sofia's developer can route file writes through an edit tool that carries this check.